**I switched our CLI export of Claude Enterprise plugins to `--format raw`. Does that change anything about getting the full list?**

It does. List plugins (`GET /v1/organizations/plugins`) in the Plugins API can return fewer rows than `limit`, or no rows at all, while the `next_page` cursor is still set. The CLI normally allows for this and keeps requesting pages while `next_page` is set, but `--format raw` is the exception. The list iterators in every SDK except PHP also allow for it.

Wherever paging isn't handled for you, as in PHP and cURL, request each page yourself and send the previous response's `next_page` as the `page` parameter. End the loop only when `next_page` is `null`. A short or empty page is not always the last one.